**How a finance team keeps Claude's billing access to itself**

Suppose a finance team wants Claude's help with billing data but wants only its own people able to make those requests. The team's billing system can be connected to its private finance channel, which restricts Claude's use of it to that channel's members. What Claude can do there is bounded by the permissions given to the account created for Claude. In Claude Tag, this arrangement is an example of a tool connected for members only.